# Category Placeholders in Anthropic's HR Plugin

The HR plugin (`human-resources`) in Anthropic's knowledge-work-plugins GitHub repository is a people operations plugin designed primarily for Cowork, Anthropic's agentic desktop application, and it also works in Claude Code. It reaches outside tools through connectors, which are MCP (Model Context Protocol) servers.

Its files refer to tools by kind. A placeholder of the form `~~category` stands for whatever tool the user connects in that category. When a plugin file says `~~HRIS`, it means the user's human resources information system, which might be Workday, BambooHR, or any other HRIS that has an MCP server.

This convention comes from a design principle that the repository's plugins share: they are tool-agnostic. A workflow is described in terms of categories such as HRIS, ATS (applicant tracking system) or email, and specific products are left out of the description. The `.mcp.json` file does pre-configure specific MCP servers, but any MCP server in the same category works.

The HR plugin defines seven connector categories, each with its own placeholder:

- ATS: `~~ATS`
- Calendar: `~~calendar`
- Chat: `~~chat`
- Email: `~~email`
- HRIS: `~~HRIS`
- Knowledge base: `~~knowledge base`
- Compensation data: `~~compensation data`

Two details of spelling are worth noting. The placeholders for ATS and HRIS keep their capital letters, while the other five are lowercase, and the two-word placeholders `~~knowledge base` and `~~compensation data` contain a space.